Results from a brewery-inventory app's own trial of Claude Opus 5.5 shift between runs, and the developer wonders how much repetition stands behind Anthropic's published effort comparison. Effort is the Claude API setting that trades cost for intelligence.

On Anthropic's subset of the SWE-bench Pro coding benchmark, the Opus 5.5 figures at `low`, `medium` (the default) and `high` each average two runs. The `xhigh` figure rests on one run. All of them took place September 19 to 20, 2026, with a cap of 16,384 tokens per turn, the same cap as the August 2026 Claude Opus 5 runs. That cap cut off 2 attempts, both at `xhigh`, and none at the other settings.

For her trial, this means treating the `xhigh` result as the least repeated one, running each effort level more than once, and logging which attempts her own per-turn cap cuts short.